Open once, fetch many times: that is the pattern for a Go token provider, the function the Anthropic Go SDK calls before each token exchange to get a SPIFFE JWT-SVID for the Claude API. Setup happens outside the function and the fetch happens inside it.

```go
const audience = "https://api.anthropic.com"

ctx := context.Background()
source, err := workloadapi.NewJWTSource(ctx)
if err != nil {
	panic(err)
}
defer source.Close()

fetchJWTSVID := func(ctx context.Context) (string, error) {
	svid, err := source.FetchJWTSVID(ctx, jwtsvid.Params{Audience: audience})
	if err != nil {
		return "", err
	}
	return svid.Marshal(), nil
}
```

The imports are `github.com/spiffe/go-spiffe/v2/workloadapi` and `github.com/spiffe/go-spiffe/v2/svid/jwtsvid`, both from go-spiffe v2.